The portfolio-rebalance-review skill in Anthropic's Claude for Financial Advisors plugin limits what its Executive Summary, the short opening written for the advisor, may say about a draft rebalance plan. When the run has produced a plan in Step 4, the summary says that the plan follows and which sleeves of the portfolio it addresses. It says nothing about how well the changes would work or what they would cost. If the advisor shares any of it with a client, the skill says to run that through /compliance first.